An upgrade stops with an error at a sheet-music publisher that runs its own engraving-review agents, and the administrator's first instinct is to retreat to last month's version.

That isn't yet the case for a rollback. When an upgrade of self-hosted Claude Managed Agents itself fails, troubleshoot the upgrade first, because it might still be possible to finish it. A rollback, the return from the new release to the one that ran before, is meant for an upgrade that causes a problem you can't fix.

Should the publisher end up there, one check comes before anything else. A deployment that uses workload authorization grants has to read the rollback rules for grants first, because a rollback can lose the grants' credentials or bring back access that was removed.